**Can I see the custom instructions people in my company have saved for Claude?**

Yes, through the Compliance API, provided yours is a Claude Enterprise organization. Call `GET /v1/compliance/organizations/{org_uuid}/user_preferences`, where `{org_uuid}` is the UUID of one organization. It returns the instructions that the organization's current members saved for Claude, in two fields:

- `conversation_preferences` holds the **Instructions for Claude** text from claude.ai.
- `cowork_global_instructions` holds the **Global instructions** text from Cowork.

The endpoint is in beta, and it is available only for Claude Enterprise organizations. Each call covers a single organization and reports on people who are members of it now.